**I'm sketching a tutoring chat that skips reasoning, and I wanted a slider so students can adjust effort while they talk. Any catch on the Claude Messages API?**

There are two catches, and both apply to several Claude models. First, those models allow thinking to be turned off only at `high` effort or lower; Claude Opus 5, Claude Haiku 5.5 and Claude Sonnet 5.5 all carry that cap. Second, on the models with this limit, effort can't change partway through a conversation, so a mid-chat slider doesn't fit. Have the student pick an effort level when the conversation begins and keep it for that conversation. "Thinking types by model," on the Thinking configuration page, names the affected models.